Claude Sheets, in which Claude builds and edits spreadsheets from a prompt, came with a stated limit at its beta launch on November 10, 2026. Anthropic wrote that "The spreadsheet functions are simple for now." For users who need all of Excel, Anthropic pointed to exporting the sheet to .xlsx or CSV, or to using Claude for Excel.